A bookstore owner asks a developer to raise the eval score of her Claude-powered shop assistant. At the outset she says the greeting and brand-voice paragraph must stay exactly as written. Partway through, the developer finds that trimming that paragraph earns several points.

Hill-climbing means changing an app and rerunning a fixed eval until the score stops moving or the budget runs out. What is off-limits is stated early, before the loop begins, and it binds every round. A change that improves the score while violating a constraint the user stated is not an improvement, however large the gain.

The trimmed paragraph therefore does not count as progress. The developer restores the owner's wording and looks for gains in the parts of the app that she left open to change, checking each proposed patch against her stated limits.